A Console organization's usage-tier spend cap started appearing as a read-only spend limit in anthropic-sdk-python, Anthropic's Python SDK, on 2026-10-15 with release 1.15.0. Narrowing the spend limit list to a workspace came on 2026-10-21 in release 2.0.0, through a filter named `workspace_id`, and that release also introduced a scope type for list spend limits called `usage_tier`.